Kepler decomposed its financial research workflows into a multi-stage pipeline and matched different Claude models to different stages. Opus 4.7 was assigned complex reasoning, such as decomposing intent, resolving ambiguity and producing structured execution plans. Sonnet 4.6 was assigned the higher-throughput stages, where tasks are more constrained. Anthropic described this arrangement in its April 30, 2026 article about the startup.